A social media intern wants ads from a small jewelry label that isn't in the competitor library, and nobody can pin down the label's Facebook page. Claude is following the QuickDesign skill for the QuickDesign CLI (`@quickdesign/cli`), where `quickdesign spy add` needs a Facebook page URL or numeric page ID to register a brand in Spy Brands.

The skill gives Claude a series of strategies for resolving the page, such as scraping the brand's homepage for a Facebook link and searching the web. It also tells Claude not to loop on this step indefinitely. If the strategies fail, Claude should accept that the brand can't be added in that turn, say so to the intern, and suggest that she get the Facebook URL manually.